During a hackathon, a student wires Claude on Vertex AI into a study-buddy chat and pushes everything it sends straight to the screen. The window fills with event objects announcing starts and stops, with the answer buried among them. Response streaming delivers several event types, and only one of them holds what a reader should see: ContentBlockDelta events carry the chunks of actual generated text. The others (MessageStart, ContentBlockStart, ContentBlockStop, MessageDelta and MessageStop) mark the beginning and end of the message and its content blocks. When he iterates over the events from `client.messages.create` with `stream=True` in the Python SDK, he should display the text from ContentBlockDelta events only. If text is all he wants, `client.messages.stream` with its `text_stream` iterator does that filtering for him.